# Compatibility checklist for newer Claude Code subcommands

Several Claude Code subcommands depend on the installed version, and some also depend on plan or platform. Check this table before rolling them out.

| Command | Claude Code version | Other conditions |
| :- | :- | :- |
| `claude import [source]` | v2.1.213 or later | Not on Amazon Bedrock, Google Cloud's Agent Platform, Microsoft Foundry or Claude Platform on AWS; unavailable when feature-flag fetching is off |
| `claude self-hosted-runner` | v2.1.224 or later | |
| `claude ultrareview` with `--post` or `--no-post` | v2.1.227 or later | `--post` applies to a `github.com` pull request target |
| `claude mcp add --web <name> <url>` | v2.1.330 or later | v2.1.332 or later on Team and Enterprise plans |
| `claude self-hosted-agent-proxy` | Use v2.1.352 or later | Linux only, public beta |

What each one does:

- `claude import` launches an interactive session running `/import` to carry over configuration from other coding agents, with `--dry-run` and `--yes` accepted.
- `claude self-hosted-runner` registers a machine or container with a self-hosted environment so that Claude Code cloud sessions run on your infrastructure. Its subcommands are `setup` (guided walkthrough), `doctor` (diagnosis) and `orchestrator` (on-demand runners).
- `--post` publishes finished ultrareview findings as a single plain comment from your GitHub account. Without it, `--no-post` applies.
- `claude mcp add --web` makes a remote Model Context Protocol server a connector on your claude.ai account, and you complete the step on claude.ai.
- `claude self-hosted-agent-proxy` runs the proxy that attaches saved credentials to requests from self-hosted sessions, using `run`, `download` (the pinned version), `status` (readiness) and `doctor` (health).